**Q: I'm new to this. IT gave me some environment variables so that Claude Code goes through our proxy and gateway, and I set them, but how can I tell whether they actually did anything?**

Run this command inside your Claude Code session:

```
/status
```

It shows which provider, base URL, and proxy the session is using. The proxy tells you whether your corporate proxy setting (`HTTPS_PROXY` or `HTTP_PROXY`) is in use. The base URL tells you whether Claude Code is pointed at your LLM gateway, the service between Claude Code and the cloud provider that is configured with a variable such as `ANTHROPIC_BASE_URL`. Compare what `/status` reports with the values that IT gave you.